**`getItems()` versus `pagingEachItem()` on a PHP list page**

`getItems()` gives the items of the current page only, and `pagingEachItem()` fetches every item. Both are called on the page that a list call in the Claude API PHP SDK returns, for instance `$client->models->list()`. One of them is needed to reach the items, because `foreach` directly over the page yields pages.

```php
$currentPageModels = $client->models->list()->getItems();

foreach ($client->models->list()->pagingEachItem() as $model) {
    echo $model->id, "\n";
}
```